**Troubleshooting: carousel cards touch the device edge in a mobile MCP App**

*Symptom.* An MCP App's product carousel in Claude looked fine on a phone until the developer set `_meta.ui.prefersBorder` to `false`. Now the first and last cards rest hard against the edges of the device.

*Why it changed.* `_meta.ui.prefersBorder` decides whether inline content has a border, and accepts `true` or `false`. When it was unset, Claude used its defaults: bordered on mobile, borderless on web. The bordered card's own padding had been absorbing most of the safe area insets, the pixel values that keep content within the visible region. Without a border, the content stretches edge-to-edge and the host adds no padding, so the app must honor `safeAreaInsets` itself.

*Should the border come back?* Not necessarily. Borderless rendering works well for carousels and other horizontally scrolling rows that ought to bleed to the screen edges while in motion. The missing piece is scroll padding.

*Fix.* Read the left and right insets from `hostContext` and apply them as `scroll-padding-inline` on the scroll container:

```js
const insets = hostContext.safeAreaInsets;
carousel.style.setProperty(
  "scroll-padding-inline",
  `${insets.left}px ${insets.right}px`
);
```

After the change, resting cards stop clear of the device edges, while cards in motion can still pass underneath them. Setting `prefersBorder` to `true` is the alternative for content that has no reason to reach the edges.